**A `404` when continuing a message thread**

Getting a `404` from the Claude API while continuing a message thread can mean that the end-customer attribution changed mid-conversation. Check the `anthropic-user-profile-id` header: adding, removing, or replacing the ID of a `passthrough` user profile produces this error. Such a profile represents an end customer like a company buying API access from you. Recovery is handled by the SDK thread helper, which starts a new thread and replays the conversation there. Keeping one `passthrough` ID on all of the conversation's requests avoids this cause.